**Could someone paste a working curl command for making an agent memory store straight against api.anthropic.com?**

Here's a minimal one, with your key in `ANTHROPIC_API_KEY`:

```bash
curl https://api.anthropic.com/v1/memory_stores \
    -H 'Content-Type: application/json' \
    -H 'anthropic-version: 2026-10-21' \
    -H 'anthropic-beta: agent-memory-2026-07-22' \
    -H "Authorization: Bearer $ANTHROPIC_API_KEY" \
    -d '{
          "name": "x"
        }'
```

Swap `"x"` for your own store name of 1 to 255 characters. The `anthropic-beta` header is needed because this Claude API endpoint is in beta; `managed-agents-2026-04-01` is accepted there as well. A 200 response returns the new memory store object, including the `memstore_...` ID that you use to attach it to a session.